A parking garage help line uses a 900-token prompt. Repeat requests reuse it on Claude Sonnet 5.5, but a test on Claude Sonnet 5 shows no reuse, with identical code.

Prompt caching on the Claude API has a minimum cacheable prompt length per model, and these two differ. The lowest minimum, 512 tokens, applies to:

- Claude Opus 5.6, Claude Opus 5.5 and Claude Opus 5
- Claude Sonnet 5.6 and Claude Sonnet 5.5
- Claude Haiku 5.5
- Claude Fable 5.2, Claude Fable 5.1 and Claude Fable 5
- Claude Mythos 5.2, Claude Mythos 5.1 and Claude Mythos 5

Claude Sonnet 5 is outside that group and requires 1,024 tokens, so 900 tokens are processed uncached, without an error. The help line can stay on a 512-token model or lengthen the prompt to 1,024 tokens for Claude Sonnet 5.